**Mythos plus async tools in Managed Agents: where does that combination work?**

Two of the three platforms support it. Claude Mythos 5.2, Claude Mythos 5.1, and Claude Mythos 5 all work with async tools in Claude Managed Agents on the Claude API and on Claude Models on Google Cloud (Anthropic managed). Async tools are the beta feature that lets an agent respond and keep working while a tool call is still running.

Claude Platform on AWS is the exception. It offers async tools in beta, but none of the three Mythos versions is among its supported models, so switching to an older Mythos release doesn't help. If the agent has to run on AWS with async tools, choose a supported model from another family, such as Claude Fable 5.2 or Claude Opus 5.6.